Resistance to prompt injection through tool results, trained into Claude Haiku 5.5 and Claude Sonnet 5.5, has a side effect for agent builders. If "use the staging branch instead" is relayed from the user as a system message directly after a tool result, these models can read it as untrusted text and disregard it. Send such words as a `text` block following the last `tool_result`, within that same `user` message. Reminders and other harness notices stay out of that block and go in a separate mid-conversation system message placed afterward.